**First time calling the claude.ai project tag endpoints. What kind of key do they take, and does being a parent organization with two linked organizations change anything?**

Requests authenticate with an Admin API key. The endpoints are in beta, so they also use the beta header value `ce-project-tags-2026-10-09`. Your parent setup does matter: every Claude organization linked under a parent organization needs an Admin API key of its own. With two linked organizations, plan on a key for each, and use the key that belongs to the organization holding the project you want to tag. If you also use the Compliance API to find project IDs, keep its `read:compliance_user_data` scope off these keys, because it can read every chat, file, and project.